**Deciding which field of a Claude document block a piece of text belongs in**

Sorting text for a cited Claude API request starts with one question: should an answer be able to cite it? A short label does not need citing and can go in the optional `title`, which has a length limit. Metadata such as a revision date or department also needs no citing and suits the optional `context`, as text or stringified JSON. The model receives both fields, yet no citation draws on them. Anything that must be citable has to sit in the document block's `source` content.